# Course Profile: AI Fluency for Scientists (beta)

"AI Fluency for Scientists (beta)" is a Claude Academy course aimed at working scientists in the life sciences. Bench, computational and clinical researchers are all in its audience, and it requires no AI experience.

| Detail | Value |
|---|---|
| Status | Beta |
| Lessons | 40 |
| Total time | 3 hours |
| Time per lesson | 2 to 7 minutes |
| Format | Mostly hands-on exercises in Claude |
| Completion badge | None |

Learners build three things during the course. The first is a workspace where Claude already knows their research, so they can stop explaining it. The second is an agent that finds the new papers in their field and reports to them every week. The third is a five-task benchmark that shows whether a new model is better at their work.

One lesson, "Give Claude a space to work," shows the hands-on style. The learner tells Claude that the goal is for it to have context about their work, goals and preferences without being told every time, and asks for a folder structure that Claude has read and write access to. The opening request is for three different options for where to create the folder. Learners are told not to worry about a perfect structure, because it is very easy to change afterward.

The lesson's takeaway is that people likely have context relevant to some, but not all, of their conversations. Claude can hold that context in organized folders and retrieve it only when it applies.